**`CLAUDE_CODE_RETRY_WATCHDOG`**

`CLAUDE_CODE_RETRY_WATCHDOG` is a Claude Code environment variable, unset by default, for unattended sessions such as CI jobs. Set to `1`, it keeps retrying `429` and `529` capacity errors past the retry count in `CLAUDE_CODE_MAX_RETRIES`.

```bash
export CLAUDE_CODE_RETRY_WATCHDOG=1
```

Exceptions exist. Outside fast mode, it stops on responses such as a spend-limit `429` or certain out-of-credits `429` responses (both v2.1.239 or later), and a `429` or `529` with the `x-should-retry: false` header (v2.1.311 or later). For that header, Claude Code still retries when the API couldn't check your usage credits.